Setting a tag value on a Claude chat, changing it, or removing it produces an entry in the Claude Compliance API activity feed. The entry sorts the affected tag keys into two optional lists of tagged IDs: keys that lost their value go in `removed_claude_project_tag_key_ids`, and keys that gained a value or had it changed go in `set_claude_project_tag_key_ids`. The chat itself is named in `claude_chat_id`. The activity type is `claude_chat_tags_updated`, and this request returns only those entries:

```
GET /v1/compliance/activities?activity_types[]=claude_chat_tags_updated
```